**Q: I've always broken messy requests into precise steps before sending them to Claude. Can Claude Fable 5 take a tangled request and work out what to do next?**

It can. Navigating ambiguity is among the areas where Claude Fable 5 improves on Claude Opus 4.8. Given a complex, multithreaded request, meaning one with several strands of work intertwined, and asked to determine the next steps, Claude Fable 5 performs well. So it is reasonable to hand over the whole request and ask it to decide how to proceed.

On ambiguous tasks Claude Fable 5 can overplan. A brief instruction counters this, telling it to act once it has enough information and to give a recommendation when weighing a choice.